**Planning an update for the week of a festival**

A music festival's crew asks Claude about stage schedules all day, through a single Docker host. The developer must deploy a config fix and needs to tell the crew whether to expect an interruption.

With the standard Docker Compose redeploy of a Claude Enterprise MCP tunnel, the answer is yes. The host takes no new requests until the open calls end (a stopping tunnel client allows them up to 60 seconds) and the new tunnel client connects.

A separate no-gap procedure starts a second Compose project from the same directory before stopping the first. It requires four conditions: the tunnel is below its tunnel client limit; `docker-compose.yaml` has no service besides `setup`, `mcp-proxy` and `tunnel-client`; the file has no `name`, `networks`, `ports`, `container_name` or named volume; and the MCP servers don't use the first project's Docker network. Otherwise, the change goes out with a gap.